**Worked example: tracing one call through the Zoom Video SDK Unity loop**

A developer has a Unity scene with a button that should trigger a Zoom Video SDK operation and then show the result on screen. The Zoom Plugin, a partner-built Claude plugin for Zoom integrations, describes a Video SDK Unity architecture that determines the route this interaction takes. Two components matter most here. The Zoom Video SDK Unity Wrapper is what the project calls to reach the SDK, and the Session Manager Script is the script that stands between the scene and that wrapper.

1. The button's handler calls the Session Manager Script and leaves the wrapper alone. The plugin's guidance reads, "Keep wrapper calls behind one Session Manager abstraction."
2. The Session Manager calls the Zoom Video SDK Unity Wrapper.
3. The wrapper emits SDK event callbacks.
4. Those callbacks return to the Session Manager.
5. Inside the Session Manager, the developer turns the callback into a definite change of Unity state. The guidance for this step is, "Convert SDK callbacks into explicit Unity state updates."
6. The Session Manager updates the Unity scene and UI, and the user sees the outcome.

Suppose the developer later adds a second panel that also needs the SDK. Calling the wrapper straight from the panel's script would place a wrapper call outside the single abstraction that the plugin recommends. Under the plugin's design, the panel calls the same Session Manager, the resulting callbacks arrive at that Session Manager, and the panel is refreshed through another explicit state update.